Having Claude act as an agent on the desktop, where it automates workflows, runs code, and creates files, is done through the mode named Cowork. Safety guidelines and sandboxing details for this desktop agent mode are available from Anthropic. In Claude Enterprise, enabling Cowork and configuring it for the organization is among the admin controls.